**Must I load the webhook signing secret in my own code?**

*I've got `std::env::var` ready to read the secret for Claude Managed Agents webhooks and hand it to the Rust SDK. What do I pass it to?*

Nothing, provided that you build the client with `Client::from_env()`. That constructor reads the secret from the environment variable `ANTHROPIC_WEBHOOK_SIGNING_KEY`, so your job is to set that variable for the process that receives the webhooks. The verification call then needs only the raw request body and the headers:

```rust
let event = client.beta().webhooks().verify(&body, &headers)?;
```

There is no third argument for a secret. The call, part of the beta Managed Agents methods under `client.beta()`, checks the delivery's signature and timestamp and returns the parsed event.